MCP tunnels come in two versions with different audiences. Each gives Claude a path to a private Model Context Protocol (MCP) server. The Claude Platform version, in research preview, is for apps and agents that you build with the Messages API or Managed Agents. The Claude Enterprise version is for members of your organization who work in claude.ai. Pick the one that matches where the server will be used.